After a trade fair, Priya has notes on the people she met, some already in her company's HubSpot account and some new. She needs to record the people, their employers, her reminders and one possible sale.

The Windsor.ai for CRM plugin, listed in the Claude marketplace, can write to HubSpot from Claude through Windsor.ai, and its listing states which actions apply to which record type. Contacts can be created, updated and upserted; an upsert updates a record that already exists and creates it otherwise, which suits Priya's mix of known and new people. Companies, tasks and notes can be created, so the employers, reminders and conversation notes each have a place. Deals can be created and updated, so she can open one for the possible sale and change it later.